Primary Owner, Owner, Admin, and User are the four member roles in a Claude Enterprise organization. Each of them is a permission level, and the role that a member holds sets that member's baseline permissions. Claude Enterprise also supports custom roles, which are assigned to groups and control feature access group by group. Custom roles are available on Enterprise plans.